`_meta.ui.domain` is a field set on an MCP App's resource. Setting it lets conversations in Claude share one sandbox origin, which an app needs if it runs its own OAuth flow. Claude validates the value against the connector URL. The field isn't available for local stdio connectors, because a local connector has no URL to hash into the required value.